# Where each Linked billing failure shows up in a Python app

An integration with Linked billing (Claude Platform OAuth, beta) talks to two services, and they report trouble in different places.

## While linking: exceptions that your handler raises

Calls to `auth.claude.com` are plain HTTP, so the exception types are the handler's own. Anthropic's Python sample uses these lines, where `params` holds the callback's query parameters and `state` is the value stored before the approval:

```python
if not secrets.compare_digest(params.get("state", "").encode(), state.encode()):
    raise ValueError("state does not match")
if params.get("iss") != "https://identity.anthropic.com/users":
    raise ValueError("iss does not match")
if "error" in params:
    raise PermissionError(params["error"])
```

After posting the code exchange, it inspects the `response`:

```python
if not response.is_success:
    raise RuntimeError(f"Exchange failed: {response.status_code} {response.text}")
return response.json()  # connection_id and the tokens
```

A `ValueError` signals a failed `state` or `iss` check, and a `PermissionError` signals a callback that carried `error`. A `RuntimeError` covers every unsuccessful exchange response, so read its text. If it shows `unauthorized_client`, look at the app first: typically no operator service account is set, no default workspace is set, or the workspace is archived.

## While billing: codes from the Claude API

A customer-billed request that `/v1/messages` refuses has its reason in `error.details.error_code`. Values include:

- `user_profile_billing_not_authorized`
- `user_profile_not_billable`
- `linked_organization_spend_limit_reached`

The first of these can follow a link that succeeded. The handler may return a valid `connection_id`, yet the connection can take about 10 seconds to work. When the first request is refused with that code inside those seconds, repeat it after they elapse, and troubleshoot only if it is refused again.